An equity research analyst named Hana has heard that one of the companies she covers might be bought by a private equity firm. She wants a leveraged buyout (LBO) model from Anthropic's financial-analysis plugin, part of the anthropics/financial-services repository, but she isn't sure what she must type when she starts it.

The plugin's `/lbo` command shows the expected input in its argument hint:

```
argument-hint: "[company name or deal details]"
```

Hana can put the company's name right after `/lbo`. The command tells Claude: "If a company name is provided as an argument, use it." She can also leave the name out. In that case the instruction is to "ask the user for the target company and deal parameters", so she supplies them when Claude asks. Either route leads to a model built with the `lbo-model` skill, which the README treats as a draft for review by a qualified professional.